Issuing and revoking an agent's identity belongs in the same place an organization already issues and revokes everything else, namely its identity provider (IdP), and policy should be applied through the groups that already exist. Jason Clinton, Anthropic's Deputy CISO, lists this among the controls any agent environment should be able to meet. Provisioning through SCIM, sign-in through SAML or OIDC and, for Enterprise plans, custom roles that scope capability by group are how Claude Cowork enforces it.